# Troubleshooting workspace header errors on the Claude API

Requests authenticated with a Developer API key can fail because of the `anthropic-workspace-id` header, which names the workspace a request uses. The status code and message point to the cause.

**400 `invalid_request_error`, header missing.** The key is scoped to the organization and the request named no workspace. The message reads:

```
This API key is not scoped to a workspace, so this request must include the anthropic-workspace-id header with the ID of the workspace to use. Add the header, or use an API key that is scoped to a workspace.
```

Both remedies in that message work.

**400 `invalid_request_error`, bad value.** The message `anthropic-workspace-id header must be a valid workspace ID.` means the header was sent but its contents aren't a valid workspace ID.

**404 `not_found_error`.** The message ``Workspace `<uuid>` not found.`` means the key can't reach the named workspace. It identifies the workspace by UUID, so it won't match the `wrkspc_` ID you sent. The workspace might not exist, or the key might work only in a different one. For a key scoped to the organization, the key's owner might lack access to that workspace.

**403 `permission_error`.** A message such as `The account linked to this API key does not have permission for this endpoint.` means the owner's role in that workspace doesn't allow the request. Workspace User and Workspace Billing are two roles that can't send Messages requests.